**Our MCP tunnel in Claude Enterprise is already at its maximum number of tunnel clients. Can I still do the gapless Docker Compose swap?**

No. The gapless method starts a second Compose project, with its own `tunnel-client` container, while the first project is still running, and one of its four conditions is that the tunnel is below its tunnel client limit. A tunnel at the limit gets the change through the regular deployment, which has a gap.

Capacity is checked again partway through. After the new tunnel client starts, read its log, where `NEW` holds the second project's name:

```bash
docker compose -p "$NEW" logs tunnel-client
```

It must show `relay authenticated` and contain no `at capacity` line. Otherwise, remove the new project with `docker compose -p "${NEW:?}" down` and undo or correct your edit immediately.